**Forwarding `defer_loading` and `tool_reference`**

A gateway operator who wants Claude Code developers to avoid loading every MCP tool upfront must pass certain request content on to the upstream. The LLM gateway has to forward the `defer_loading` fields and the `tool_reference` blocks in the body, and it has to forward their paired `anthropic-beta` value alongside them. The feature that relies on this combination of body content and beta value is MCP tool search.